**File types handled by Kotlin LSP**

Kotlin LSP, a Claude Code plugin in the Claude plugin marketplace, covers two kinds of files: Kotlin source files, which carry the `.kt` extension, and Kotlin script files, which carry `.kts`. For both, it provides what its listing calls "IDE-quality code intelligence." That description is the listing's own wording, and the listing ties it to technology from IntelliJ IDEA.